**Q: My managed agent has 40 allowed sites for search and a different 40 for fetch. That's 80 altogether. Am I over the limit?**

You're within it. On a Claude Managed Agents toolset, the maximum is 64 domains per list, whether the list is `allowed_domains` or `blocked_domains`. The `web_search` and `web_fetch` entries each carry their own list, so your two lists of 40 are measured separately. A single list of 80 would exceed the cap.

The 64-domain ceiling is one of the ways Managed Agents (Beta, header `managed-agents-2026-04-01`) differs from the Messages API, which uses the same field names. The entries also have to be ASCII, and those for `web_fetch` cannot include a path.